Sonnet requests that fail on the Claude API with a 404 `not_found_error` from the Messages API may be naming one of three models retired during 2026 on Anthropic-operated platforms. February 19, 2026 was the retirement of `claude-3-7-sonnet-20250219`, deprecated on October 28, 2025. June 15, 2026 was the retirement of `claude-sonnet-4-20250514`, deprecated on April 14, 2026. November 30, 2026 was the retirement of `claude-sonnet-4-5-20250929`, deprecated on September 30, 2026. Partner-operated platforms such as Amazon Bedrock follow their own schedules.